An organization that routes Gmail or Google Drive traffic through a gateway of its own may want Claude to attach files to emails or upload files to Drive in Claude Desktop on 3P. That works as long as the names of Google's tools and their descriptions both come through the gateway. The ability arrives with version 20.10192.0 and is switched on by `mcpFileUploadsEnabled`, the key that lets Claude send files to the servers in `managedMcpServers`.